Mei owns a troubleshooting agent that reads a long device log to find a few useful lines. She kept it separate because of how much it reads, and now asks whether the log fetcher is the real problem.

The support-desk example plan in Anthropic's single-agent-loop-kit repository raised this as an open question in its audit of 2026-10-08. Its `diagnostics` subagent read about 31k tokens per call, from a 900-line log where about 7 lines mattered. The audit gave it the verdict `as-tool`, meaning the main agent calls it as a tool, with medium confidence.

The plan asked owners whether the `fetch_device_logs` tool could return only ERR/WARN lines, or search the log. If so, diagnostics might be a `fold` with a better tool, moving into the main agent instead of staying `as-tool`. The plan left the question unanswered.